The scope of a Claude Enterprise MCP tunnel is claude.ai. It makes a private Model Context Protocol (MCP) server available to the organization's members as a custom connector, and that is the extent of its coverage. It does not carry traffic for the Messages API or for Claude Managed Agents. Reaching the same server from either of those takes another tunnel, set up separately as an MCP tunnel on Claude Platform.